**What is `DEFAULT_MAX_FILE_BYTES`? I spotted it in `anthropic.lib.tools.agent_toolset` and don't remember it from the Python SDK version I learned on.**

You probably knew it as `READ_MAX_BYTES`. That was the agent toolset constant's name in the `anthropic` Python SDK 0.x, and 1.x calls it `DEFAULT_MAX_FILE_BYTES`. The module path hasn't moved.

The two names don't coexist. Version 1.x removed `READ_MAX_BYTES`, so code that still imports or references it breaks and has to be updated everywhere it appears.

```python
# 0.x
from anthropic.lib.tools.agent_toolset import READ_MAX_BYTES

# 1.x
from anthropic.lib.tools.agent_toolset import DEFAULT_MAX_FILE_BYTES
```

The change is a pure rename, so replacing the identifier is all the work involved.